Three department heads, a general counsel, a controller and a sales director, each ask a pilot coordinator the same thing: what should my team try first with an AI agent, and how will we tell whether it worked?

Anthropic's Claude Cowork deployment guide has a suggestion for each. For Legal, the first use case is NDA review and redline against the team's playbook, measured by review turnaround time and queue depth. For Finance, it is variance analysis with root-cause commentary, measured by time from close to narrative and analyst hours per cycle. For Sales, it is pre-call research and brief generation, measured by prep time per call and rep-reported confidence.

The guide describes each as a Level 1 entry point, a single real deliverable that Claude produces against actual files and systems, chosen because it converts quickly into a skill after a few runs by hand.